A plugin installed on your own computer at user or local scope isn't available when you open a Claude Code cloud session. For cloud use, the plugin has to be on your claude.ai account, and you need to begin a new session after adding it. The ways to add one are choosing a listed plugin, adding a marketplace, or uploading a plugin, though an Owner decides which are open to you on Team and Enterprise plans. The page for this is claude.ai/customize/plugins.